# Questions from first-time users of MCP tunnels

**Can anyone turn on MCP tunnels on Claude Platform?**
Not yet. The feature is a research preview, and trying it starts with an access request at https://claude.com/form/mcp-tunnels.

**I created a tunnel, so why is the agent MCP server picker not showing it?**
The picker applies two filters. A tunnel must belong to the same workspace as the session, and it must have one or more active certificates. If the certificate is missing, register a CA certificate. If the workspace is wrong, open the session in the workspace where you created the tunnel.

**My `curl` test against the proxy fails. Is TLS broken?**
Probably you ran something like this against the proxy, the component that forwards tunnel traffic to your MCP servers:

```bash
curl https://<proxy>:8080
```

The `wrong version number` failure is the expected result. That listener speaks plaintext WebSocket, and the TLS session from Anthropic is carried inside the WebSocket stream. For a real check, send a request through a Managed Agent or the Messages API.

**A real request fails too. What do I check first?**
Work through three layers in sequence:

1. The outbound connection from your stack to the tunnel edge. The logs of cloudflared, the component that makes this connection, are the starting point.
2. The inner TLS between Anthropic and your proxy. A rejected certificate appears in the proxy log as `tls handshake failed`.
3. Routing and IP validation from the proxy toward the upstream MCP server.